**Q: Listing org invites and getting rid of one, Anthropic Go SDK. Methods and return types?**

Use `List` and `Delete` on `client.Organization.Invites`.

`List` takes an `anthropic.OrganizationInviteListParams` query, calls GET /v1/organizations/invites, and returns `*pagination.Page[anthropic.OrganizationInvite]`. The page type is `pagination.Page`, not `pagination.PageCursor`.

`Delete` takes the invite ID string, calls DELETE /v1/organizations/invites/{invite_id}, and returns `*anthropic.OrganizationInviteDeleteResponse`. That is a dedicated response type, so a variable declared as `*anthropic.OrganizationInvite` won't hold it.

```go
// client is your SDK client; ctx is a context.Context.
var query anthropic.OrganizationInviteListParams
page, err := client.Organization.Invites.List(ctx, query)

deleted, err := client.Organization.Invites.Delete(ctx, inviteID)
```

As the code shows, each method takes the context first and returns an `error` second.